**What the round-0 diagnostic controls**

The round-0 diagnostic reads output-token share, turns per task and effort sensitivity before a Claude model × effort cost search begins. Its result sets where eval repeats get spent, whether near the top tiers' low-effort cells or in the bottom rows. It never sets the entry point of the staircase walk, the procedure that steps down a model tier on a pass and up in effort on a fail.